**Azure Key Vault checklist for an Anthropic CMEK key**

Azure Key Vault has four causes to review when an Anthropic customer-managed encryption key (CMEK) fails verification:

- **Organization tag:** the key's current version needs the right one.
- **Key type or length:** for an unsupported type, or an AES key shorter than 256 bits, create a key of a supported type and add that key instead.
- **Role assignment:** a new one can take a few minutes to take effect, so wait and try again.
- **Network rules:** if they block Anthropic, check them against the vault settings Anthropic needs.